**Size-based chunking with overlap in production**

Size-based chunking with overlap splits text into equal-length strings that share some characters with their neighbors. It is often the go-to choice for production RAG (Retrieval Augmented Generation) pipelines, including those built with the Claude API, because it is simple, reliable and works with any document type. Its results may not be perfect. It does consistently produce reasonable chunks that won't break the pipeline.